**Worked example: pricing a cached prompt on Claude Opus 5**

A product assistant built on Claude Opus 5 sends the same 100,000-token manual with each of 20 questions. With prompt caching, the repeated text is billed once as a cache write and afterward as cache reads. Prices are per million tokens (MTok).

| Item | Claude Opus 5 price |
| :--- | :--- |
| Input | $5 / MTok |
| Output | $25 / MTok |
| 5-minute cache write | $6.25 / MTok |
| 1-hour cache write | $10 / MTok |
| Cache read | $0.50 / MTok |

The manual qualifies for caching, since the minimum cacheable prompt length on Claude Opus 5 is 512 tokens. The totals below cover only the manual and assume one write followed by 19 reads.

- **No caching:** 20 × 0.1 MTok × $5 = $10.00.
- **5-minute cache:** a $0.625 write plus 19 reads at $0.05 each comes to $1.575.
- **1-hour cache:** a $1.00 write plus the same $0.95 of reads comes to $1.95.

Questions and answers are billed in addition. For work that can run through the Batch API, input and output on Claude Opus 5 are discounted by 50%.

The $0.50 read price is 10% of the Claude Opus 5 base input price, and that ratio does not hold for every model. Reads cost 5% of base input on Claude Opus 5.6, Claude Opus 5.5, Claude Sonnet 5.6 and Claude Sonnet 5.5. They cost 2.5% on Claude Fable 5.2, Claude Mythos 5.2, Claude Fable 5.1 and Claude Mythos 5.1. On Claude Opus 5.6, whose base input is $4 / MTok, a read is therefore $0.20 / MTok, and the same 19 reads cost $0.38.